`/seo-audit` in Anthropic's Marketing plugin runs a comprehensive SEO (search engine optimization) audit with five parts: keyword research, on-page analysis, content gaps, technical checks and competitor comparison. Another command in the plugin, `/email-sequence`, designs and drafts multi-email sequences for nurture flows, onboarding, drip campaigns and more.